# Design note: an API key inventory screen

This note describes an internal screen that shows an organization's API keys. Its data comes from the Claude API's List API Keys endpoint, `GET /v1/organizations/api_keys`, and its columns follow the key object in Anthropic's example response.

**Columns**

| Column | Field | Example value |
|---|---|---|
| Name | `name` | `"Developer Key"` |
| Key hint | `partial_key_hint` | `"sk-ant-api03-R2D...igAA"` |
| Kind | `key_type` | `"user"` |
| Status | `status` | `"active"` |
| Created, expires | `created_at`, `expires_at` | `"2024-10-30T23:58:27.427722Z"` |
| Creator | `created_by`, with `id` and `type` | type `"user"` |
| Acts as | `principal` | `{"type": "user_actor", "user_id": "user_..."}` |
| Scope | `scope` | `{"type": "workspace", "workspace_id": "wrkspc_..."}` |

Each row is keyed by `id`, for instance `apikey_01BcDeFgHjKmNpQrStUvWxYz`. The `type` field reads `"api_key"` in the example and gets no column.

**Key value.** The example response shows the key value only as the abbreviated `partial_key_hint`. The screen therefore displays the hint and offers no button for copying a full key.

**Nested objects.** The `principal` and `scope` shapes in the table come from a key whose `key_type` is `"user"`. The renderer reads the `type` inside each object before it reads `user_id` or `workspace_id`.

**Navigation.** The endpoint paginates with cursors, which are object IDs that mark a position in the list. The optional `after_id` query parameter returns the page immediately after the given object, and `before_id` returns the page immediately before it. The screen accordingly has Next and Previous buttons, built on `after_id` and `before_id`, in place of numbered pages.